After a week of work, Henrik's seating-chart widget can detect that a newer copy of itself has appeared further down the Claude conversation. So far he only fades the old chart to grey. In testing, a handler in the faded chart still pushes its outdated layout into the conversation.

Fading is one of three steps that the MCP App supersession pattern asks for. When a widget sees a younger sibling on the shared `BroadcastChannel`, meaning a copy whose server-minted key ranks as newer, it marks itself superseded. It then greys out its UI, disables its buttons, and short-circuits all calls that mutate model context or inject messages. Model-context updates are data a widget makes available for Claude to read through a tool call.

Henrik needs the last two steps because each live copy sends messages and model-context updates independently, whatever it looks like on screen.